November 9 appears twice in the availability details of one Claude model, once for 2026 and once for 2027. The 2026 date marks the day it was released, and the 2027 date is a floor: the model will not be retired before then. The model with these dates is Claude Mythos 5.2, which is the same model as Claude Fable 5.2 but open only to organizations verified through Anthropic's verification programs.